**The "update your memory" prompt for Claude Tag**

```text
@Claude update your memory for this channel so this doesn't happen again.
```

Sent after correcting Claude Tag in a Slack thread, this message makes Claude save the correction to its memory for the channel. Claude then applies it in future threads for everyone in the channel. The extra message is needed because an ordinary correction has a narrow reach: it fixes only the thread in which it was given.